**Changing the Claude Code managed settings mode and group order together**

An organization can switch its Claude Code managed settings mode and rearrange its RBAC (role-based access control) Group order in a single atomic write, or change just one of the two. The Claude API's beta Organization endpoints provide this as Update Claude Code Managed Settings Configuration:

```
POST /v1/organizations/claude_code/managed_settings/configuration
```

The present mode and order are read by sending `GET` to that same URL.